**A plugin already supplies the MCP server. I only want to control which of its tools are permitted in our third-party Claude Desktop. Must I also spell out how to launch it in `managedMcpServers`?**

No. Claude Desktop v2.110.0 (2026-09-15) allowed a `managedMcpServers` entry in third-party (3P) deployments to use `transport: "policy-only"`. An entry with that transport sets tool permissions for an MCP server that a plugin provides, without declaring how to launch the server. This arrived in the same release that made `managedMcpServers` and `orgPluginSettings` entries apply to MCP servers from any installed plugin, including ones that run locally, so the policy-only entry is the way to write permissions alone for such a server.